The browser flow (`inferenceFoundryAuthFlow` set to `browser`) is one of three Entra ID sign-in flows in Claude Desktop on 3P (third-party) with Microsoft Foundry. It completes sign-in without **Allow public client flows** being enabled on the Entra ID app registration, a setting that the device-code and broker flows both require. Conditional Access policies that block the device-code authentication flow do not apply to the browser flow.